The legacy Usage and Cost API includes Claude Managed Agents (beta) session usage in its usage report. Group the report by `account_id` or by `service_account_id` to learn which account the usage is reported under. An `account_id` value identifies the member who started the session. It applies to two kinds of session: those started in the Claude Console, and those started with a personal key that is scoped to a single workspace.